The monthly invoice for a telescope retailer's "ask a hard science question" widget shows no spending on the expert model that was wired in as backup, and answer quality looks unchanged.

This pattern uses the advisor tool: an executor model handles the task and can consult a stronger advisor model. Attaching the tool does not guarantee consultations. On October 7, 2026, Anthropic ran the 198-question GPQA Diamond set twice per configuration, at default effort with server-side fallback off. Claude Haiku 5.5 and Claude Sonnet 5.5 each received a Claude Opus 5.5 advisor, with no prompt asking for consultations. Neither executor called the advisor on any question.

Scores came in 0.5 points (Claude Haiku 5.5) and 1.0 points (Claude Sonnet 5.5) above the executor alone, both within run-to-run noise. The developer should add prompt text that asks for consultations, then track advisor tokens per request to see whether calls happen.